At the end of most days, Marcus, a freelance event planner, scribbles leftover tasks on a sticky note. Half the notes disappear, and he starts the next morning unsure which vendor calls he made and which he postponed.

Claude Cowork has a skill for closing the day. The /update skill, which ships with the Productivity plugin, logs what landed and what slipped, and it queues tomorrow's opener, meaning the work that the next day begins with. Marcus adds the Productivity plugin and, before he stops working, runs:

```
/update
```

The skill is the evening partner of /start, the same plugin's skill for writing a one-page start-of-day briefing. Where an admin manages plugins, Productivity may not be available yet.